**We run Claude through Amazon Bedrock. Where do I send a request to size a prompt before I actually run it?**

Use the token-counting endpoint from the Claude API beta reference, which measures a message (tools, images and documents included) without creating it. On Amazon Bedrock you send a POST to this address:

```
https://bedrock-mantle.$AWS_REGION.api.aws/anthropic/v1/messages/count_tokens
```

Replace `$AWS_REGION` with your AWS region. The host begins with `bedrock-mantle`, and the path has an `/anthropic` segment in front of `/v1/messages/count_tokens`. That segment is easy to miss if you copy the path from the direct API, where the URL is `https://api.anthropic.com/v1/messages/count_tokens`.